A request such as "Show me where the authenticate function is defined" asks Claude to find a symbol definition. "Find all references to the UserService class" asks it to locate references across a codebase, while "Insert a logging statement after the validateInput method" calls for a targeted edit. These are the sample prompts for Serena, a code analysis plugin in the Claude plugin marketplace. After installation of Serena, Claude gains the semantic code tools for such requests automatically.